**Troubleshooting: an MCP server loads in Claude Code although it isn't on the allowlist**

*Symptom.* You set `allowedMcpServers`, the Claude Code setting that lists permitted MCP servers, yet a server with no matching entry is running.

*Likely cause.* Several groups of servers skip the allowlist check. Work out whether the server belongs to one of these.

**Your organization supplied it.** Every entry in the `managedMcpServers` managed setting skips the allowlist. An entry in `managed-mcp.json` also skips it, provided its values use no `${VAR}` expansion outside `env`.

**It is built in.** Some servers that come with Claude Code are exempt. Examples are the `ide` server, which Claude Code connects to in a running VS Code or JetBrains IDE, and Claude in Chrome in terminal sessions.

**The host app registered it.** In-process `type: "sdk"` servers registered by the app that started the session go further than the other groups. They bypass all three policy checks: merging the lists, the `deniedMcpServers` denylist, and the allowlist. A denylist entry therefore won't stop them. This description doesn't cover the desktop app's connectors, which are handled separately.

**It is `claude-artifacts`.** On Claude Code v2.1.337 or later, the server that Claude uses to publish artifacts can load with no allowlist entry. Putting it on the denylist is an unreliable fix, because Claude might still publish through the built-in `Artifact` tool. If the goal is to stop publishing, turn artifacts off for your organization.

This list isn't complete. Claude Tag's Slack tools and the `claude-code-remote` server on a self-hosted runner are exempt as well.